**Node.js status line for Claude Code: how do I cache git data and expire it?**

Build the path from `os.tmpdir()` and the session ID, then compare the file's modification time with the clock. In the code below, `data` is the parsed JSON that Claude Code sends on stdin, and `fs`, `os` and `path` are loaded with `require`:

```javascript
const sessionId = data.session_id;

const CACHE_FILE = path.join(os.tmpdir(), `statusline-git-cache-${sessionId}`);
const CACHE_MAX_AGE = 5; // seconds

const cacheIsStale = () => {
    if (!fs.existsSync(CACHE_FILE)) return true;
    return (Date.now() / 1000) - fs.statSync(CACHE_FILE).mtimeMs / 1000 > CACHE_MAX_AGE;
};
```

A missing file is stale, and so is one older than `CACHE_MAX_AGE`. Both `Date.now()` and `mtimeMs` are divided by 1000 so that the comparison happens in seconds. Using `process.pid` in the name would defeat the cache, because it differs on each invocation.